**Why each tool gets its policy: a support agent on Claude Managed Agents (beta, Python)**

A permission policy decides whether the server allows a tool call (`always_allow`), holds it for approval (`always_ask`) or evaluates it (`auto`). One way to choose is to ask what a customer's ticket could achieve by leading the agent to that tool.

```python
tools = [
    {
        "type": "agent_toolset_20260401",
        "default_config": {"enabled": False,
                           "permission_policy": {"type": "always_ask"}},
        "configs": [
            {"name": "read", "enabled": True,
             "permission_policy": {"type": "always_allow"}},
            {"name": "write", "enabled": True,
             "permission_policy": {"type": "auto"}},
            {"name": "web_fetch", "enabled": True,
             "allowed_domains": ["help.example.com"],
             "permission_policy": {"type": "auto"}},
        ],
    },
    {
        "type": "custom",
        "name": "lookup_order",
        "description": "Look up one order by its ID.",
        "input_schema": {
            "type": "object",
            "properties": {"order_id": {"type": "string"}},
            "required": ["order_id"],
        },
    },
]
```

`read` views the draft and changes nothing, so it runs freely. `write` can alter files only in the sandbox. `web_fetch` can open only help center pages, because `allowed_domains` holds a single host. With the reach of both so small, `auto` is enough and neither needs `always_ask`.

`lookup_order` sets no policy and stays on the custom tool default, `always_allow`. Two conditions justify that: the tool only reads, and the application checks its calls, confirming that the order belongs to whoever sent the ticket. The application also keeps the order API key, which is why the agent has no `bash` and no credential.

The other five built-in tools have no entry in `configs`, so `"enabled": False` leaves them off. If a teammate later adds `{"name": "edit", "enabled": True}` and forgets a policy, `edit` inherits `always_ask` from `default_config`.